**Can I try the Claude Code base action on my own machine before pushing, and what do I need for that?**

You can. The Claude Code base action in anthropics/claude-code-action is tested locally with a script that automates the local testing setup:

```bash
./test-local.sh
```

Local testing relies on `act`, a tool used to run GitHub Actions workflows locally. It also requires the `ANTHROPIC_API_KEY` environment variable, so set that before you run the script. Note that this environment variable is spelled differently from `anthropic_api_key`, which is the action input that carries the API key when the base action uses its default provider, the Anthropic API.